**The `modules` key in `hooks/hooks.json`**

`modules` gives Claude Code the path to a plugin's code, and its presence is what makes the plugin a mod. Claude Code reads `hooks/hooks.json` when it loads the plugin. List one path, relative to `hooks.json`:

```json
{
  "description": "The first-mod hooks module",
  "modules": ["./register.js"]
}
```

Here the path leads to `register.js` in the same `hooks` directory, the file whose functions run on events. Use Claude Code v2.1.287 or later.